# Handoff note: state of our Claude retention bucket on Google Cloud

Sam, this is where customer-owned storage stands. It's the Enterprise Frontier Safeguards feature (beta) that keeps Sealed Safety Data in our own Google Cloud Storage bucket.

**Region.** Any region in the **Google Cloud region** list of the Claude Console's **Connect storage** dialog is permitted. I took the recommended `us-east5`. Anthropic reads and writes the bucket from there, and a different region can affect our network transfer costs.

**First attempt.** The bucket name turned out to be taken. The fix is to delete the storage destination (the Console's record of our bucket) and start bucket creation over with a new name and a new empty folder. I used **Delete** in the row menu under **Storage destinations**, which works for a destination showing **Needs setup** or **Ready**. Deleting a destination leaves any bucket and Anthropic's grants in the project, and the first apply's key and roles are still in ours.

**Second attempt.** The apply hasn't been run yet. If Google Cloud pushes back:

- It refuses a grant to an Anthropic account or to Cloud Storage: allow the accounts, then reapply.
- An organization policy refuses the key or the bucket: check our other policies, then reapply.
- It refuses a grant or the bucket in a new project: wait 10 minutes, then reapply.
- The failure has no specific fix: apply again from the same folder, with the same values.

**One more case.** **Test setup** may say that another organization has used this bucket. You would then repeat the delete and restart with a new bucket name and a new empty folder. The earlier bucket, key and roles would stay where they are.